**Q: I ran the Claude Academy eval pipeline and every test case scored 10. So my prompt is already perfect, right?**

Those scores say nothing about your prompt yet. The first version of `run_test_case`, the Python function in the course "Building with the Claude API" that runs and grades one test case, doesn't grade anything. It assigns a fixed number:

```python
output = run_prompt(test_case)

# TODO - Grading
score = 10
```

Every response from Claude gets a 10, whether it is good or bad. The placeholder is useful because it lets you test the overall pipeline before grading exists: loading cases, calling Claude and collecting results. For the scores to be meaningful evaluations of Claude's performance, you have to replace the hardcoded value with real grading logic, known as a grader.